The mockup for an internal admin screen at a boat rental service has columns for who, why and when, with a reviewer's name under "who." Access Transparency, available to eligible Claude Platform customers, fills two and a half of them. Each `anthropic_access` event on the Compliance API Activity Feed names the Anthropic team in `accessor_department`, the reason in `reason_code`, and the time in `accessed_at`:

```json
{
  "accessed_at": "2026-06-08T17:12:06.478035Z",
  "actor": { "type": "anthropic_actor", "email_address": null },
  "accessor_department": "Safeguards",
  "reason_code": "safety_review"
}
```

The individual employee is never disclosed. The `actor` object always holds the value shown in this excerpt, so there is no name or address to display. The developer relabels the first column "Team" and binds it to `accessor_department`.